**`!feedback` in Claude Tag**

`!feedback` opens a form in Slack for sending comments about Claude Tag to the team that builds it, together with a note describing what the report includes. It works alone or with text after it:

```text
@Claude !feedback
@Claude !feedback the channel summary skipped the pinned thread
```

In the second form, Claude copies your words into the form as a starting draft. You can still edit that draft before you submit.